Data Access audit logs in Google Cloud supply the log evidence when you verify a Claude Tag Google Cloud identity connection, which lets Claude call Google APIs through workload identity federation. Google keeps these logs off by default, so enable them before you run the test. Turn them on for the Security Token Service API and for Cloud Storage. When the connection acts as a service account, also turn them on for the IAM Service Account Credentials API.